**Q: I'm new to message threads on the Claude API. What do the first and later requests actually look like?**

Message threads (beta, flag `message-threads-2026-08-12`) use two request shapes. The first sends your full `system` prompt and `messages` history and creates the thread. Each later request carries only the new message and points to the previous response's ID, because the thread already holds the system prompt and earlier messages. In Python:

```python
first = {"system": system, "messages": history, "thread": {"type": "create"}}
...
later = {"messages": [new_message], "thread": {"type": "continue", "previous_message_id": previous.id}}
```

`previous` is the response to your last call. These dictionaries show only the parts that threads change. Expect no savings on the first call, since it still uploads the full conversation. The smaller requests begin with the second call.